**Decision guide: link, form button, or native control for a Claude button**

A Claude button starts either sign-in or Linked billing approval in Claude Platform OAuth, which is a Beta Service. How you build it depends on your route and on where the button runs.

*Your page is HTML and the route is reached by an ordinary link.* Use `<a class="claude-button">` wherever the button should show, with `href` set to your route, such as `/auth/claude` for sign-in or `/claude/billing/link` for Linked billing. The element carries the Claude logo itself as inline SVG, so you add no Anthropic host to your Content Security Policy for the button.

*Your route needs a form submission, such as a `POST`.* Replace the `<a>` with `<button type="submit" class="claude-button">` inside a form, and make your route the form's action. The logo and the words stay the same, and the same styles apply. One policy check follows: if your Content Security Policy includes a `form-action` directive, list `https://auth.claude.com` in it, because your route redirects to that host.

*The button is built without HTML, as in a mobile or desktop app.* Take the logo from the file `claude-logo.svg` and apply the colors and sizes specified for the button. If you make it larger or smaller, scale the sizes together as the web button does, where everything except the border and the focus outline follows the font size. Hide the logo from screen readers, since the words already name the button. The web markup achieves this with `aria-hidden="true"` on the SVG.